Tools in the Python library of Anthropic's agent-sdk-workshop hand back a structured dict instead of a bare string. Each function decorated with the Agent SDK's `@tool` must return a `content` list whose item has `type` set to `"text"` and the output under `text`:

```python
{"content": [{"type": "text", "text": "..."}]}
```

Writing that nesting by hand in every tool is unnecessary, since the workshop supplies a helper that wraps a string in the required shape. Its name is `_text_result`.